An operations manager at a small design agency is cataloguing what each add-on her team uses with Claude can touch. She has already sorted most of one website add-on's tools under "content" and "domains", and wants to be sure nothing is left off the sheet.

For the WordPress plugin for Claude, four entries in the Claude marketplace listing fall outside those two groups:

```
docs
wpcom-blocks-allowed
wpcom-change-account-currency
wpcom-checkout-url
```

Of the four, `docs` is the only one without the `wpcom-` prefix. The names of the others refer to allowed blocks, changing the account currency and a checkout URL. Her sheet needs a third group for them, next to content tools such as `wpcom-content-items-list` and domain tools such as `wpcom-domain-details`. The listing adds that users choose what the agent can do on each site.